Thinking something through, handing off a piece of work, and building software are three distinct kinds of activity, and each maps to its own way of working with Claude. The first belongs in Chat, the second in Cowork and the third in Code (Claude Code). Knowledge workers mostly spend their time in the first two, for quite separate purposes. All three are modes of the Claude desktop app.